A finance partner asks a platform team what their planned language port will cost, and the tech lead is tempted to reply with a round figure that feels about right.

The README of Anthropic's Claude Code Migration Kit advises against that. It says to budget "with a visible multiplication: units of work × per-unit estimate, never a vibes number." The scale is large enough to matter, since the README warns that a production-scale port can consume billions of input tokens inside two weeks.

The tech lead writes down the count of units, writes down an estimate for one unit, and shows the product with both factors in view. In the kit's default structure-preserving migration the unit is a file. In a redesign, the unit of work is a module or subsystem instead. The README adds that the figure should be weighed against what the spend buys.